**Why Claude Code can keep working, billed elsewhere, after a login expires**

Model requests in Claude Code sometimes continue after the user's claude.ai login has expired, with the charges going to a different organization. The cause is a second saved credential, which requests can use in place of the expired login and whose organization pays for them. A profile created with `ant auth login` is one example. Users on Team or Enterprise plans may get no such continuation and can instead see `Login expired` or `Login reached its time limit` despite having that extra credential.